**Worked reconciliation: three claude.ai project lists that disagree**

An analyst preparing to use the project tag endpoints (beta, header `ce-project-tags-2026-10-09`) pulls project IDs three ways and gets lists of different lengths. Each source has its own rule for inclusion.

| Source | Inclusion rule | ID location |
|---|---|---|
| Export CSV | Spend in the chosen period | **Project ID** column, when grouped by project |
| Claude Enterprise Analytics API | Activity in the requested period | `project_id` |
| Compliance API, List projects | Every project | `id` |

**A project used two months ago is missing from the CSV.** The export, on the spend by project or tag page under **Organization settings** (claude.ai/admin-settings/usage/projects), covers classic projects and projects in the new projects experience alike, but its period extends no further back than the last 30 days.

**Several CSV rows share one name.** Any project that isn't open to the whole organization is shown as **Private project**, so rows should be matched on ID.

**The Analytics list has no classic projects.** The analyst called only `GET /v1/organizations/analytics/projects`, which serves the new projects experience. Classic projects come from Get Chat Project Usage, where the test is chat activity in the period.

**Some IDs appear only in List projects.** This listing also includes projects that nobody has used and classic projects that were deleted, which makes it the source for those cases. It needs the Compliance API turned on and the `read:compliance_user_data` scope. A key with that scope can read all of the organization's chats, files, and projects, so the analyst ran the listing with a separate key and not with the key that sets tags.